**Audience fields of `claude_survey_created`**

`audience_group_ids`, `audience_departments` and `audience_cost_centers` are optional string arrays on `claude_survey_created`, the Claude compliance activity (`GET /v1/compliance/activities`) for an admin's launch of an in-app survey. `audience_group_ids` lists tagged IDs of the groups the survey was opened to, such as "rbac_group_01HX...". The other two hold the department and cost center values the admin selected, exactly as the organization's identity provider sends them through SCIM. Each of those two lists is empty when the survey did not target by that attribute.